**Our teams call several different Claude models through the API. Is there a way to see which model is eating the most tokens?**

Yes. Ask the Admin Messages Usage API (`usage_report/messages`, which needs an Admin API key) to group its results by model. Add `"group_by[]": ["model"]` to the query parameters, keeping the square brackets in the parameter name, and then read the model name from each result's `model` field. In Python, `start_time` and `end_time` are UTC datetimes and `response` is the parsed JSON:

```python
params = {
    "starting_at": start_time.strftime("%Y-%m-%dT%H:%M:%SZ"),
    "ending_at": end_time.strftime("%Y-%m-%dT%H:%M:%SZ"),
    "group_by[]": ["model"],
    "bucket_width": "1d",
}

for bucket in response.get("data", []):
    for result in bucket.get("results", []):
        model = result.get("model", "Unknown")
```

Keep a running token total per model across the buckets. The endpoint paginates, so include later pages when `has_more` is true.